# Decision guide: which fix for an auto mode denial in Claude Code?

Claude Code's auto mode replaces routine permission prompts with a classifier. When the classifier stops a call, a notice like this appears:

```
bash blocked by auto mode · /permissions · Auto mode: [Data Exfiltration]
```

The bracketed text names what the classifier matched. If that is a rule built into Claude Code, pass its name without the brackets to read the full wording, as in this example for another rule:

```bash
claude auto-mode defaults --label 'Git Destructive'
```

While `/status` shows `Auto mode server` as `Enabled`, the server's built-in rules can differ from this output.

A `Blocked by auto mode` line means the classifier judged the call unsafe, unless the text instead reports a problem with the classifier. Choose by what you need:

| Need | Fix |
|---|---|
| Claude must reach a package registry, internal domain or repository host throughout the task | Add the destination to `autoMode.environment` |
| A command should be allowed from now on | Add an `allow` rule |
| You intended this action once | State the intent in your next message and let Claude retry |
| The `Blocked by auto mode` prompt is showing | Allow the action there; with **Always allow** on a shell command, Claude Code can also add a permission rule for that exact command |

The first two changes need no file editing in the CLI, because the **Auto mode** tab of `/permissions` accepts both. The desktop app lacks that tab.

Approving an action on the terminal's **Recently blocked** tab is not a lasting fix. It creates no permission rule, and the retry faces the same check, so it may be blocked again.